**`RotateImage` and `cv::rotate`**

`RotateImage` is the OpenCV helper in the Zoom plugin's raw video capture guide that handles the rotation value of a Zoom Windows Meeting SDK frame. It calls `cv::rotate` with a flag chosen by angle: 90 maps to `cv::ROTATE_90_CLOCKWISE`, 180 to `cv::ROTATE_180`, and 270 to `cv::ROTATE_90_COUNTERCLOCKWISE`. Any other value returns the image unchanged.

```cpp
cv::Mat RotateImage(cv::Mat& image, int rotation) {
    cv::Mat rotated;
    switch (rotation) {
        case 90:
            cv::rotate(image, rotated, cv::ROTATE_90_CLOCKWISE);
            break;
        case 180:
            cv::rotate(image, rotated, cv::ROTATE_180);
            break;
        case 270:
            cv::rotate(image, rotated, cv::ROTATE_90_COUNTERCLOCKWISE);
            break;
        default:
            rotated = image;
            break;
    }
    return rotated;
}
```